**Timeline: Claude for Small Business and the Claude SMB Tour**

Lina Ochman, Head of U.S. SMB at Anthropic, described this sequence of events. SMB refers to the small business owners and operators the program serves.

**Before launch.** Anthropic surveyed 503 small business decision-makers. They named data security more often than any other barrier to adopting AI. The concern carried into the tour, where questions on data privacy, security and governance were the first asked at every stop. Ochman added that Anthropic's product data shows owners getting far more value when they feel confident enough to connect their tools, and adoption stalling when they have doubts.

**May.** Anthropic launched Claude for Small Business, a Claude Cowork plugin built alongside QuickBooks, PayPal, HubSpot, Canva, DocuSign and other small business tools. It links Claude to the software owners already use and does back-office work. Anthropic also released AI Fluency for Small Businesses, a course created with PayPal about owners' workflows, tools and broader needs, which includes tactical guidance on judging AI outputs.

**The following six weeks.** Anthropic and its build partner Tenex ran the Claude SMB Tour, a series of free, half-day workshops. The stops were Chicago, Tulsa, Dallas, Hamilton Township in New Jersey, Baton Rouge, Birmingham, Salt Lake City, Baltimore, San Jose and Indianapolis. At each one, AI fluency training was paired with a hands-on Claude Cowork session in which roughly 100 owners automated something real in their business. Total attendance passed 1,000 owners and operators.

**September 10, 2026.** Ochman's article "What 1,000 small business owners taught us about AI" set out the lessons of the tour and what is next for the program.